**Can I tell when one Claude session sent a message into another in Claude Tag?** They all show `role` as `user`, which threw me.

Look for the `delivery` object. In Claude Tag, two kinds of message can reach a session outside a person's turn: messages from other Claude sessions, and Slack posts by other bots. The Compliance API's remote session transcript (Claude Enterprise) returns most of these as `user` messages carrying `delivery`, which states how the message arrived and, where that was recorded, who sent it.

Mind the two hedges. "Most" means some of these messages aren't returned that way, and the sender is present only where recorded, so your parser should tolerate its absence.